Before letting his team connect their monitoring account to Claude, an engineering manager at a mobile game studio wants a full inventory of the operations Claude would gain. The team keeps its observability data in honeycomb.io, so the relevant integration is the Honeycomb connector in the Claude marketplace.

Its listing names 13 tools. Grouped by the wording of their names, eight begin with `get_`:

- `get_dataset`
- `get_dataset_columns`
- `get_environment`
- `get_query_history`
- `get_slos`
- `get_team_info`
- `get_trace`
- `get_triggers`

Two begin with `list_`, namely `list_datasets` and `list_environments`. The remaining three are `run_unsaved_query`, `search_columns` and `feedback`.

These 13 tools are what the Honeycomb connector provides for querying and exploring observability data and SLOs (service level objectives) in a honeycomb.io account, and the manager can review them by name before anyone selects "Add to Claude."